**Reviewing uploads to Claude projects, I can't find file names in the Compliance API Activity Feed. Do sensitivity labels get dropped as well?**

Sensitivity labels are shown. When a member uploads a file to a chat or a project, the Activity Feed (`GET /v1/compliance/activities`) shows that file's Microsoft Purview sensitivity labels, also called MIP labels.

Names work differently. As of September 24, 2026, `filename` and `title` on file, project document, and artifact activities are always `null`, empty, or omitted. A name has to be looked up by ID through the matching metadata endpoint, using a Compliance Access Key with the `read:compliance_user_data` scope, and that lookup is impossible once the file is deleted. Reading the feed itself takes the `read:compliance_activities` scope.